**The `compaction_block` variable and its two conditions**

`compaction_block`, in Anthropic's Python pattern for keeping recent turns under threshold compaction (Claude API, beta), holds the first response block of type `"compaction"`, or `None`. History is rebuilt only if two conditions hold: the block was found, and its `content`, the summary, is not `None`. `stop_reason` takes no part in the decision, since a blocked summary reports `"refusal"` instead of `"compaction"`.

```python
compaction_block = next(
    (block for block in response.content if block.type == "compaction"), None
)
should_rebuild = compaction_block is not None and compaction_block.content is not None
```